Someone assigned to the Claude app in Google Workspace may be unable to sign in after the organization has reconfigured SSO for an email domain change without directory sync (SCIM). One cause is a blank field. Every assigned person, including those added later, needs an address recorded: the one on their Claude account, or their own address when no Claude account exists yet. The field in question is the custom user attribute created in Google Workspace for the change.